**Spotting flag-supplied and organization-supplied settings in Claude Code**

Some Claude Code settings come from outside your own settings files, and you can still see them listed. If your organization's managed settings are in effect, their entry states in parentheses how they got to your machine. If you launched the session with JSON through the `--settings` flag, those values are listed under the name `Command line arguments`. Both show on the `Setting sources` line, found on the **Status** tab after you run `/status` inside Claude Code.